Multi-mode, absorbance and fluorescence plate reader files can be sorted by type to find their native allotropy parser and Vendor enum value. The .xlsx group is Tecan Magellan (`TECAN_MAGELLAN`), Thermo SkanIt (`THERMO_SKANIT`), Agilent Gen5 (BioTek) (`AGILENT_GEN5`) and Agilent Gen5 Image (`AGILENT_GEN5_IMAGE`). The .csv group is Revvity Kaleido (`REVVITY_KALEIDO`), BMG LabTech Smart Control (`BMG_LABTECH_SMART_CONTROL`) and PerkinElmer EnVision (`PERKIN_ELMER_ENVISION`). Molecular Devices SoftMax Pro (`MOLDEV_SOFTMAX_PRO`) uses .txt, while BMG MARS (CLARIOstar) (`BMG_MARS`) takes .csv and .txt. All nine are listed by the instrument-data-to-allotrope skill in Anthropic's Bio-Research plugin.